**Q: Optimization Function Selection skill: what do I get at the end?**

You get a 2-page Impact Assessment Document. The skill, part of the scientific-problem-selection skill in Anthropic's bio-research plugin, tells Claude to produce it as the output deliverable. Page 1 is titled Framework and Scoring. It categorizes the project, defines the two metrics used to judge it, and records a self-assessment on each. Page 2 is titled Communication and Alignment. It deals with how the project fits your values, which evaluation mismatches to avoid, how to present the work, how it compares with other projects, and what to do next.